**Do not resend first messages after a sandbox start failure on Amazon Bedrock**

After a sandbox fails to start, resending a session's opening messages is the wrong step for a Claude Managed Agents session on Amazon Bedrock that has an `s3_mount` or `s3_object` resource. The session retains whatever messages it accepted at creation, so the beta API's instruction is not to send them a second time. The messages in question are those passed in `initial_events` on the Create Session request.